An exploit chain, as Anthropic described it when announcing Claude Mythos 5.2 in AWS GovCloud (US) on November 30, 2026, is formed by linking several weaknesses that each look minor on their own. Such a chain can let attackers access sensitive information, gain control of systems or disrupt key services. Anthropic noted that serious vulnerabilities can stay hidden when code is checked one service at a time, including those that stem from how systems connect and work together.